Processing a return might draw on three things at once: the order history, the current cart and the product catalog. When an agent system is split into one subagent per domain, that overlap forces a choice between duplicating access across the subagents and handing off mid-task. The returns case is how Anthropic's September 2, 2026 guide to commerce agents illustrates its point that domains in commerce rarely divide cleanly.